An engineer new to a fitness startup has been asked to add live group classes to the product, and he wants to know which calls come first and which must wait.

For the Zoom Video SDK, the session lifecycle reference in the partner-built Zoom plugin (part of Anthropic's knowledge-work-plugins repository) gives a canonical order of six steps:

1. Create the client.
2. Call `init`.
3. Call `join`.
4. Get the stream with `getMediaStream`, after joining.
5. Start audio/video and render based on events.
6. Leave the session and clean up.

The sequence matters because, according to that reference, calling APIs out of order is behind many reports of video not showing and audio not starting. He can structure his code around these six steps, keeping stream access after `join` and placing cleanup at the end, when the class is over and the session is left.